**The research product is missing after joining**

Mateo, a postdoc in a plant genetics group, accepts his invitation to the lab's new Claude workspace. He was told that Anthropic's product for scientific work came with the subscription, yet it isn't available to him, and he wonders whether the lab has to buy it separately.

No extra purchase is needed. The product is Claude Science, and it is included in the Claude Team plan for scientists, the discounted Team subscription for verified academic and non-profit research groups. It does have to be switched on first, and that step belongs to an Owner or Primary Owner of the organization.

Mateo should ask someone with one of those roles to open Organization settings > Claude Science (claude.ai/admin-settings/claude-science) and turn it on.